An IT program manager has just finished giving every employee a login to an AI assistant, and her boss asks whether the project is done. She suspects that handing out access was the easier part.

The experience of Cyera, a cybersecurity company, points the same way. In Anthropic's Cyera case study, once access to Claude was solved, attention turned to what teams did with it. Steve Klementowski, Cyera's VP of AI, explained why training mattered: "Learning these tools requires time in them, so we have to invest in enablement." He also described where the company was putting its effort next: "Now we're focusing on the most strategic projects that we can take on, and how we can help level up our teams." His two stated priorities were strategic projects and stronger teams.